An imaging engineer has a callback that fires for every Zoom video frame, and he holds a pointer to the frame object. His processing code needs the picture's size and the actual pixel bytes, and he doesn't know how to get them out.

In the Zoom Video SDK for Windows, that object is a `YUVRawDataI420`, a raw YUV420 frame. As the `video-sdk/windows` skill in the partner-built Zoom plugin (anthropics/knowledge-work-plugins) shows, its dimensions come from `GetStreamWidth()` and `GetStreamHeight()`, and its three planes come from `GetYBuffer()`, `GetUBuffer()` and `GetVBuffer()`.

```cpp
void onRawDataFrameReceived(YUVRawDataI420* data) override {
    int width = data->GetStreamWidth();
    int height = data->GetStreamHeight();

    char* yBuffer = data->GetYBuffer();
    char* uBuffer = data->GetUBuffer();
    char* vBuffer = data->GetVBuffer();
}
```

These five values are what the skill's sample passes on to its YUV-to-RGB conversion, so he has everything he needs to convert and draw the frame.